Getting the highest video resolution available across different Zoom Meeting SDK Linux versions calls for a graceful fallback rather than one fixed value. The Zoom plugin's scenarios guide lists the candidates from highest to lowest, `ZoomSDKResolution_1080P`, `ZoomSDKResolution_720P` and `ZoomSDKResolution_360P`, and walks through them until one is accepted. The loop ends with `break` as soon as the result equals `SDKERR_SUCCESS`, and the method being tested on each pass is the renderer's `setRawDataResolution(res)`:

```cpp
for (auto res : resolutions) {
    SDKError err = video_renderer->setRawDataResolution(res);
    if (err == SDKERR_SUCCESS) {
        std::cout << "Using resolution: " << res << std::endl;
        break;
    }
}
```